**Briefing: the `/dd-prep` command in Anthropic's private-equity plugin**

Anthropic's GitHub repository anthropics/financial-services bundles skills, slash commands, and data connectors into vertical plugins, grouped by financial-services vertical. The private-equity plugin includes `/dd-prep`, a slash command that readies the user for a diligence meeting or expert call. Its file, `plugins/vertical-plugins/private-equity/commands/dd-prep.md`, reads in full:

```markdown
---
description: Prep for a diligence meeting or expert call
argument-hint: "[company name] [meeting type]"
---

Load the `dd-meeting-prep` skill and generate targeted questions, benchmarks, and red flags to probe.

If details are provided, use them. Otherwise ask for the company, meeting type (management presentation, expert call, customer reference), and topic focus.
```

The block between the `---` lines describes the command. It states the purpose and hints at two arguments, `[company name] [meeting type]`.

The body holds the instructions for Claude. The first one names a skill, `dd-meeting-prep`, which Claude is told to load, along with three things to generate: targeted questions, benchmarks, and red flags to probe.

A second instruction governs input. Details that the user has supplied are to be used. Without them, Claude is directed to ask about three points: which company is involved, what type of meeting it is, and what the topic focus should be. Three meeting types are named, which are the management presentation, the expert call, and the customer reference. Topic focus is on this list of questions even though the argument hint does not include it.

The repository's README warns that nothing in it constitutes investment, legal, tax, or accounting advice, and that users are responsible for verifying outputs.